**Scoping a Claude smart report when IdP groups don't match teams**

Groups in an identity provider (IdP) don't always line up with functional teams such as sales or finance, which makes them a poor filter for a team-level report. A Claude Enterprise organization in that position can send two user attributes through SCIM provisioning instead. The mapping is done in the SCIM app configuration, which most IdPs support, and the incoming values become filter choices for new smart reports. The two attributes are department and cost center.